**Why `ID$1` is left unchanged in a skill or command**

If a Claude Code skill or command contains text like `ID$1` and it comes through literally, that is intended. Version 2.1.347 (December 14, 2026) changed the handling so that a dollar sign and number written after one or two capitals is not replaced. To get the argument in that spot, write it the longer way:

```
$ARGUMENTS[1]
```